**Does the Claude TypeScript tool runner check tool arguments before calling my function? I turned on eager input streaming and I'm nervous about half-formed objects.**

It does when you define the tool with `betaZodTool`, a beta helper in the Claude TypeScript SDK. The tool runner, the loop that executes the tools Claude calls, validates every tool input against your Zod schema first and never calls `run` on input that fails. This matters with `eager_input_streaming: true`, which streams tool input as it is generated: the SDK's parser is tolerant, so it can let through an object with missing or mistyped fields. The schema check catches those.

```typescript
import { betaZodTool } from "@anthropic-ai/sdk/helpers/beta/zod";
import { z } from "zod";

const getWeather = betaZodTool({
  name: "get_weather",
  description: "Get current weather for a location",
  inputSchema: z.object({ location: z.string() }),
  run: async ({ location }) => `72°F and sunny in ${location}`,
  eager_input_streaming: true, // an option from SDK 0.136.0
});
```